After a rebrand, a coffee importer moved its staff's Google addresses to a new domain. The next morning a buyer signed in to Claude with her company login and found no chats at all, as if she had never used it.

Under Google Workspace single sign-on (SSO), on Claude Team plans, Enterprise plans, and Console organizations, Google sends the address from the Claude SAML app's email attribute at each sign-in, and that address determines which Claude account the user lands in. The email address on an existing Claude account can't be changed. Once Google began sending the new address, the buyer landed in a new, empty account. Keeping users on their existing accounts means setting up Google to keep sending Claude their current addresses, through a custom user attribute. Organizations that use Google directory sync (SCIM) can't take that route and should keep the old domain as the primary email.